Client-side MCP helpers are SDK helpers on Claude Platform whose job is type conversion: they convert between MCP types and Claude API types. They are intended for developers who run their own MCP client. Typical reasons for running one include working with local servers, MCP prompts or MCP resources.